**Reference: The 24 Tools of AfterShip Channels for TikTok Shop, Sorted by Verb**

The AfterShip Channels for TikTok Shop plugin for Claude lists 24 tools. They span account checks, stores, products, listings, orders, shop performance, affiliate setup, creators, samples and outreach. Sorting the names by their opening verb shows how the set is distributed.

**Three names begin with `check-`** and concern status and plans:
- `check-billing-plan`
- `check-onboarding-status`
- `check-affiliate-plan`

**Seventeen names begin with `get-`**, which makes this the largest group:

| Subject | Tools |
|---|---|
| Categories and stores | `get-ecommerce-categories`, `get-ecommerce-stores`, `get-sales-channel-stores` |
| Products and listings | `get-products`, `get-product-listings`, `get-smart-list-result` |
| Orders and performance | `get-orders`, `get-tiktok-shop-performance` |
| Affiliate | `get-affiliate-skill`, `get-affiliate-listings` |
| Creators | `get-creator`, `get-creator-lists`, `get-creator-list` |
| Samples | `get-samples`, `get-sample` |
| Outreach | `get-outreaches`, `get-outreach` |

**Four names use a verb that appears only once as an opening:**
- `smart-list-products`, which belongs with the product tools
- `enable-affiliate-store`, an affiliate tool
- `search-creators`, a creator tool
- `resolve-creators`, also a creator tool

Three pairs of names differ only in being plural or singular: `get-creator-lists` and `get-creator-list`, `get-samples` and `get-sample`, and `get-outreaches` and `get-outreach`. The phrase "smart-list" occurs in two names, `smart-list-products` and `get-smart-list-result`. The three groups add up to the full count, since 3 plus 17 plus 4 is 24.